**Meaning of the error code `runner_pool_restricted`**

`runner_pool_restricted` is an `error_code` on `400` responses from the Claude Tag API, a beta for Claude Enterprise organizations. It concerns restricted pools, the self-hosted runner pools that only some members may use, and has two causes:

- The request puts a Slack channel or workspace on a restricted pool.
- The channel or workspace is already on one, and the request changes or clears its environment.

One exception applies: if the refused request also set the channel up, the code is `slack_channel_set_up_settings_refused` instead.